# Two AWS routes to Claude, compared feature by feature

An AWS customer can reach Claude through Amazon Bedrock or through Claude Platform on AWS, which Anthropic operates. They are separate platforms with separate feature lists.

| Feature | Claude Platform on AWS | Amazon Bedrock |
|---|---|---|
| Fast mode | Not supported | Not supported |
| Task budgets | Beta | Not supported |
| Server-side `fallbacks` | Unconfirmed | Not supported |
| Cache diagnostics | Unconfirmed | Not supported |
| Per-message `effort` | Beta | Beta |

**Task budgets.** Of the first four rows, this is the only one where an AWS route has confirmed support. The beta header is `task-budgets-2026-03-13`, which also applies on the Claude API, Vertex AI and Microsoft Foundry.

**The two unconfirmed cells.** Neither feature's docs page names Claude Platform on AWS. For fallbacks, use the SDK middleware there. For cache diagnostics, run a test before the application depends on them.

**Per-message `effort`.** This feature sets effort through a system message's `output_config` and needs beta `mid-conversation-output-config-2026-07-01`. Its full model list is Claude Opus 5, Opus 5.5, Opus 5.6, Sonnet 5.5, Sonnet 5.6, Haiku 5.5, Fable 5.1, Fable 5.2, Mythos 5.1 and Mythos 5.2, with thinking required on Sonnet 5.5 and Haiku 5.5. Each AWS route narrows that list differently:

- Claude Platform on AWS leaves out the Mythos models.
- Claude in Amazon Bedrock covers Claude Opus 5.5, Fable 5.1 and Mythos 5.1.
- The Bedrock InvokeModel API covers Claude Opus 5.5, Opus 5.6, Sonnet 5.6, Fable 5.1, Fable 5.2 and Mythos 5.2, with the beta value in the request body's `anthropic_beta` array.

A team that needs task budgets on AWS therefore has to use Claude Platform on AWS, while a team that needs per-message `effort` on Claude Mythos 5.2 on AWS has to use Bedrock InvokeModel.